How different the systems are decides between two fallback approaches in Anthropic's bio-research plugin. For very different systems, each dataset gets its own scVI model, and the latent spaces still need a further alignment step using CCA or Harmony:

```python
adata1.obsm["X_scVI"] = model1.get_latent_representation()
adata2.obsm["X_scVI"] = model2.get_latent_representation()
```

With only moderate system effects, a single scVI model is used, set up with `batch_key="sample"` and `categorical_covariate_keys=["system", "technology_version"]` and built with `n_latent=30`. Both appear as alternatives in `batch_correction_sysvi.md`, the scvi-tools skill's sysVI reference.